# Why MCP Gained Icons and Website Links: SEP-973

Before SEP-973, an implementation of the Model Context Protocol (MCP), meaning a server or client program, exposed only namespaced metadata about itself. A client that wanted to show where a tool came from could display a generic label and nothing visual. SEP-973, titled "Expose additional metadata for Implementations, Resources, Tools and Prompts," set out to close that gap. @jesselumarie created it on 2025-07-15 as a Standards Track proposal, and it has since reached Final status.

The proposal adds two optional fields to the `Implementation` schema. The first, `icons`, lets a client identify a third-party implementation by sight. In a slash command interface, for instance, an icon tells the user at once which tool or resource source is in use. The second, `websiteUrl`, lets a client link straight to the implementation's documentation, so more information is a single click away.

Servers and clients can both use the fields, for all implementations. The proposal expected, however, that server-provided implementations would be the first to adopt them.

The design has two roots. It builds on prior work in web manifests, and it combines the changes from two pull requests, PR #417 and PR #862, into one enhancement. It also allows an icon to be offered at several sizes, because client user interfaces differ in what they need.

A Final SEP is kept as a historical record of the design as accepted. Protocol changes made after finalization do not appear in SEP-973, so anyone implementing these fields today should take the current MCP specification and its changelog as the authoritative requirements.